**Failed last check** in the Claude Console means that a bucket you connected for the Enterprise Frontier Safeguards (EFS) beta didn't pass its most recent check. In the Admin API, the same result appears on the bucket's External Storage record, for status `available` or `active`, as `status.healthy` set to `false`. The opposite value is weaker evidence: a bucket that has stopped working can keep reporting `true` for `healthy`.